A new support hire named Wen has two drafts open: one explaining how to set up webhook notifications and one about a blank screen customers keep reporting. She is unsure how either should begin.

Anthropic's customer-support plugin, in the knowledge-work-plugins repository, includes a `/kb-article` skill for drafting knowledge base articles, and it settles this with a formula. Every article starts with a sentence that restates the problem or task in plain language. A how-to opens with "This guide shows you how to [accomplish X]." A troubleshooting article opens with "If you're seeing [symptom], this article explains how to fix it." Wen's first draft would begin "This guide shows you how to set up webhook notifications," and her second would begin "If you're seeing a blank page, this article explains how to fix it."